**Core Maintainers by MCP priority area**

Three priority areas in the Model Context Protocol (MCP) roadmap last updated 2026-11-16 have the following responsible Core Maintainers:

- Agent Identity and Enterprise-Ready Security is the responsibility of Paul Carleton and Den Delimarsky.
- Improved Primitives is the responsibility of Kurtis Van Gent, Peter Alexander and Den Delimarsky.
- Improved SDK Developer Experience is the responsibility of Den Delimarsky and David Soria Parra.

Anyone interested in contributing can reach the named maintainers on Discord.